**Q: I'm typing in a text box inside a pane that a Claude Code mod opened. Do I have to tab out of it before I can close the pane?**

No. Press Ctrl+X and then X, and the pane closes even while the field has focus. That chord is the default for the `pane:close` action.

Claude Code groups its keyboard shortcuts by context, meaning the part of the interface where a binding applies. The scroll, resize and close actions for a mod's pane apply in the `Pane` context, which covers a pane with keyboard focus. `pane:close` also applies in the `PaneField` context, which covers an input field or select in the pane having focus. You can change the key in `~/.claude/keybindings.json`, which `/keybindings` opens.